Toggling web search or citations is a change that invalidates two levels of the Claude API prompt cache: system and messages. The cache is a prefix ordered `tools` → `system` → `messages`, and these are the two levels following `tools`. Direction doesn't matter, so enabling either feature and disabling it have the same effect when one request differs from the request before it.